Each input token in a cached Claude API request is priced by what happens to it. A token newly stored under the 5-minute lifetime carries a 25 percent premium over the base input price. One retrieved from the cache is far cheaper than uncached input, by an amount that depends on the model. One that is neither stored nor retrieved pays the regular input rate. Absent from this accounting is the number of markers dividing the prompt into independently cacheable sections, because `cache_control` breakpoints are free.